A vendor of meeting-notes software on Claude Platform wrote a small script that lowercases the client ID for every encryption key request, because its first client used Google Cloud. The next client, a manufacturer, keeps its keys in Azure.

The script's habit is wrong for this client. For Enterprise Frontier Safeguards (EFS), a customer's Azure Key Vault key carries a tag named `anthropic-efs-user-profile`, and its value is the customer's user profile ID with the capitals kept, for example `uprof_011CZkZCu8hGbp5mYRQgUmz9`. Lowercase applies to the Google Cloud KMS label instead. The manufacturer adds this tag where Anthropic's Azure Key Vault guide adds the organization tag, in addition to that tag. It then sends the vendor three values: the vault URI, the key name and the tenant ID.